**Compliance API session list filtered by user, and the Slack sessions where someone mentioned Claude are missing. Why?**

The cause is ownership. In the Compliance API, a Claude Tag session started by a mention belongs to Claude's agent rather than to a person. The `user_ids[]` filter narrows a list by user, so a list filtered that way leaves mention-started sessions out. Their absence from such a list reflects how the sessions are attributed, and a `user_ids[]` result should not be read as covering them. Transcripts of Claude Tag sessions started in Slack are returned by the remote session endpoints, in a beta for Claude Enterprise organizations announced on November 3, 2026.